The Explanatory Output Style plugin for Claude directs its educational insights at the user's own codebase. Three subjects are in focus: implementation choices specific to that codebase, the pattern conventions it follows, and design trade-offs. Generic programming concepts are outside the intended scope, so the points Claude offers under this plugin are meant to be about the particular project being worked on rather than programming in general.